Aquarium keepers go home at six, and after that an agent built on Claude Managed Agents compiles the day's feeding and water-test records with nobody at a screen. Some evenings the run stalls waiting for permission, so the developer plans a helper that approves whatever comes up.

The pause comes from the agent's permission policy, the setting that governs approval of tool calls. Under the `auto` policy, a call can pause for approval:

```typescript
default_config: { enabled: true, permission_policy: { type: "auto" } }
```

In the TypeScript SDK, the application gives its answer from the loop that streams the session's events. For a run that no person is watching, that answer is `deny`. The planned helper is the wrong fix, because answering `allow` to every paused call is never acceptable. The evening job should reply `deny` each time a call pauses.